Amara shipped a background warm-up for her Claude-powered code review bot, and it feels quicker, but her team lead wants evidence beyond a stopwatch that the cache is being used.

With speculative prompt caching (warming the prompt cache while the user types), the check is `cache_read_input_tokens` in the response's `usage`. In the Anthropic Python SDK:

```python
print(response.usage.cache_read_input_tokens)
print(response.usage.cache_creation_input_tokens)
```

The Claude Cookbook demo, published May 15, 2025, showed both patterns. The request on a warm cache reported 151,629 cache read input tokens and 0 `cache_creation_input_tokens`. The standard request, with no warming, reported the reverse: 0 cache read tokens and 151,629 cache creation tokens. If Amara's real request looks like the second case, it created the cache itself and did not hit the warmed one.